`BetaTelemetryDestinationTestResult` is the outcome of testing a telemetry destination in the Claude API's beta Telemetry Destinations endpoints. It appears as `result` in the response of `POST /v1/organizations/telemetry_destinations/{destination_id}/test`. Its type is `success`, or `failure` with the reason given in `error`. The test response itself has status 200 whether or not the destination answered with a 2xx status.

```
BetaTelemetryDestinationTestResult = BetaTelemetryDestinationTestSuccess or BetaTelemetryDestinationTestFailure
```